**Telling a tool request from a final answer**

An application that gives Claude tools needs to know whether a response asks for a tool to be run. The Claude Messages API signals a pending tool call with the value `tool_use`. The Claude Cookbook's Paris weather example shows the sequence on Claude Sonnet 5.5: one response requested the `weather` tool, and the next, which held the finished recommendation, reported `end_turn` and brought the loop to a stop.

```text
Stop reason: tool_use
Follow-up response received. Stop reason: end_turn
```

Both values are read from the same field, `response.stop_reason` in the Anthropic Python SDK.